The Anthropic SDK for Google Vertex, the TypeScript/JavaScript library that reaches the Claude API via Google Vertex AI, supports Deno v1.28.0 or higher. In Deno, the import places an `npm:` prefix ahead of the package name to bring in the `AnthropicVertex` client class:

```js
import { AnthropicVertex } from "npm:@anthropic-ai/vertex-sdk"
```